**Does `ANTHROPIC_LOG` work in every Anthropic SDK? Setting it for my Go tool runner did nothing.**

Only three SDKs read that environment variable: Python, TypeScript, and Java. Go, Ruby, C#, and PHP ignore it, which explains your result. Where it's supported, the variable enables the SDK's logging, including details of requests and responses:

```bash
export ANTHROPIC_LOG=info

# More verbose output
export ANTHROPIC_LOG=debug
```

If your goal is to learn why a tool failed in the tool runner (the beta helper that executes Claude's tool calls), handle that in your own code. No SDK other than Python logs failed tools, so in Go, catch and log the error inside the tool function before returning it.